**Twenty problems times three runs is 60, but Anthropic's WideSearch cost-concentration chart covers 59. Was an outlier dropped?**

The missing run was left out because no cost was recorded with its result. That sixtieth run was billed $10.91 USD out of the $432.31 USD total, so the chart omits about 2.5% of the spend. The chart comes from a WideSearch run of 20 problems with 3 runs per problem, carried out August 3 to 4, 2026, and costed from per-request billing records. It is separate from Anthropic's main WideSearch measurement of 200 problems on August 1 to 2, 2026. WideSearch is a benchmark of broad web-research tasks graded on a many-row table.